To show a diff after a Claude Code turn, a plugin needs the file that was edited plus its text before and after. Those details can be captured during the turn from the Edit, Write and MultiEdit tool calls. The Replay Theater mod in anthropics/claude-code-playground captures them this way, though its MultiEdit handling is untested. According to the mod's README, this recording is observation only: no edit is blocked, altered or held up by Replay Theater.